Marcus handles payables for a regional hospital supplier. His manager asks him to prove that the total owed to vendors in the main ledger equals the sum of the individual vendor balances, and he wants to know the order of steps.

The reconciliation skill in Anthropic's finance plugin, published in anthropics/knowledge-work-plugins, gives a four-step process for reconciling the general ledger (GL) to a subledger, the detailed record behind a control account. First, pull the GL balance for the control account as of period end. Second, pull the subledger trial balance or detail report as of the same date. Third, compare the totals, which should match if posting is real-time. Fourth, investigate any differences, such as timing of posting, manual entries not reflected, or interface errors. For Marcus, the control account is accounts payable and the detail is the AP subledger aging, both dated at period end.